Uploading a file to a site and executing script in a page are both unavailable to Claude until you opt in, when you use the beta browser toolset in Anthropic's Python or TypeScript SDK. Opting in has a precondition: you also supply an approval function, named `confirm`. Construction fails with a configuration error when one of these actions is enabled without it. (A TypeScript `confirm: null` gets past construction but causes all calls to be refused.) The two actions are the toolset members `file_upload` and `javascript_exec`.